**So L'Oréal just has one model handle the math, the product lookups and everything else in its analytics tool?**

No. L'Oréal chose not to rely on a single model for all tasks in its conversational analytics system, and built specialized agents for specific functions. Claude is the orchestrator that sends each kind of work to the right one. Calculations are routed to a dedicated calculator agent. Product dimensions are delegated to a product master data agent, and geography queries are handled by a geography master data agent. The Claude Platform case study on L'Oréal adds that Claude also coordinates with semantic API agents and data retrieval systems when an employee asks a question in natural language.